# Glossary of `ant apply` Terms for Claude Managed Agents

**`ant apply`.** The Anthropic CLI command recommended for keeping agents, environments, skills, memory stores, vaults and deployments under version control. It reads resource definitions from a repository, prints a plan, and creates or updates on the Claude API whatever differs. Version 2.18.0 of `ant` or later is needed, since earlier releases can refuse to apply some agents and deployments; `ant --version` reports what is installed.

**Agent file.** One file per agent, such as `agents/summarizer.md`. In this Markdown form, the YAML frontmatter is the agent's configuration and the text beneath it is the system prompt.

**`claude-lock.json`.** The record of each managed resource's ID, written by `ant apply` and committed with the resource files. Running `ant apply` without file arguments reconciles all the files that this record already tracks.

**Deployment file.** A file such as `deployments/nightly.md`. It looks like an agent file, but its parts carry other meanings: the frontmatter is the body of the deployment create request, and the Markdown text is the message that starts every run.

**Memory store file.** A single file per store, for example `memory_stores/notes.yaml`.

**Skill directory.** The one resource kind that is a folder instead of a file. `SKILL.md` sits at the folder's root, as in `skills/pr-summary/SKILL.md`.

**Vault file.** A definition of the vault container alone. `vaults/team.yaml` holds `display_name`, plus metadata, and nothing more. A credential is never written into it.